A language tutoring app keeps its lesson openers on a Model Context Protocol (MCP) server, where the teaching staff maintain them. The developer has been copying that wording into the app by hand, and the copies keep drifting out of date.

The app can fetch the MCP prompt from the server and send it to Claude. The Anthropic TypeScript SDK's beta helper `mcpMessages()` converts the prompt's messages from MCP types to Claude API types. With `mcpClient` as a connected MCP `Client`, call `getPrompt` and pass the converted result to `anthropic.beta.messages.create()`:

```typescript
import { mcpMessages } from "@anthropic-ai/sdk/helpers/beta/mcp";

const anthropic = new Anthropic();

const { messages } = await mcpClient.getPrompt({ name: "my-prompt" });
const response = await anthropic.beta.messages.create({
  model: "claude-opus-5-6",
  max_tokens: 1024,
  messages: mcpMessages(messages)
});
console.log(response.content);
```

If the prompt holds a value that the Claude API doesn't support, such as a resource link, `mcpMessages()` throws `UnsupportedMCPValueError`.